Marketing, commerce, and service each bring priorities to a brand's website, and those priorities can compete. According to Justin Wexler, President of Netomi, they are weighed against one another while a customer is exploring the site, and the experience is adapted accordingly. The system he credits with this is Netomi's Agentic Digital Experience, abbreviated ADX.